After a garden-supply retailer discontinues its seed subscription, the Claude agent that handled that product has no more work. The developer plans to rename it "DO NOT USE" and note today's date in a wiki. Claude Managed Agents has an archive operation for agents, and the PHP SDK calls it with the agent's ID alone:

```php
$archived = $client->beta->agents->archive($agent->id);
echo "Archived at: {$archived->archivedAt->format(DateTimeInterface::ATOM)}\n";
```

`$agent->id` is the ID that `$client->beta->agents->create()` returned and that the application stored. The call hands back an object whose `archivedAt` property records when the agent was archived. Since `archivedAt` is a date-time, `->format(DateTimeInterface::ATOM)` renders it for a log line or a database column, which replaces the wiki note with a timestamp from the platform.